**Change impact: adding a free-text assistant to a product that uses EFS**

A scheduling app runs on Claude Platform with Enterprise Frontier Safeguards (EFS), the beta feature, limited to select models, that sends customers' safety data to a bucket the platform or the customer holds. The company holds the key and bucket, and its offering is non-promptable. That combination is the one EFS path without a per-customer eligibility check, so a single user profile (the API record whose ID travels with each request) stands for the entire application. On a cloud platform, Claude Platform on AWS included, the company would have needed to ask its account team before taking that path.

Now the team wants to add an assistant panel. Four consequences need review.

1. **Classification.** Run Anthropic's test for promptable and non-promptable offerings. It answers whether end users can send open-ended prompts and get open-ended output. A yes makes the offering promptable.
2. **Permission.** Being approved to offer EFS doesn't guarantee that a company may offer it for a promptable product. If the company is unsure, it should ask Anthropic before starting setup, through its Anthropic account team or, lacking one, the sales team.
3. **Onboarding.** With a promptable offering and a platform-held key and bucket, each customer must be eligible, and onboarding means getting that customer's user profile approved.
4. **Routing.** Customers who turn out not to be eligible don't get EFS through the company. Their requests go through a separate workspace where EFS is off.

One limit holds whatever the classification: if a customer serves Claude onward to customers of its own, those downstream customers can't get EFS through the company.